**Q: Bare email addresses OK in `allowedPolicyMembers` for the EFS accounts?**

No. In a Google Cloud organization policy, each address needs `serviceAccount:` in front of it:

```text
serviceAccount:anthropic-efs-ingest@anthropic-storage-us.iam.gserviceaccount.com
```

`constraints/iam.managed.allowedPolicyMembers` lists single accounts, so if it applies to the bucket's project, add every account that customer-owned storage for Enterprise Frontier Safeguards (EFS, in beta) requires. Seven of them are at `anthropic-storage-us.iam.gserviceaccount.com`: `anthropic-efs-ingest`, `anthropic-efs-read`, `anthropic-efs-maintenance`, `anthropic-efs-media-erasure`, `anthropic-efs-verify`, `anthropic-efs-transcripts` and `anthropic-efs-review`. The remaining one is your project's Cloud Storage service agent, `service-<project number>@gs-project-accounts.iam.gserviceaccount.com`, which takes the same prefix. After saving, give the policy up to 15 minutes to take effect.